An engineer notices a tunnel token sitting in a place that other people can read, or merely has reason to think a copy was made. For an MCP tunnel in Claude Enterprise, both situations are handled alike, whether the token is a setup token or a connect token: they call for the leak response. No waiting period applies. Work begins immediately on the tunnel's page in claude.ai, and the person who begins it is an Owner or Primary Owner.